**I'm fairly new to this. If I want to see every RBAC Group we have in Claude Enterprise, and then look at just one, is that two separate GET calls?**

Yes, the Claude platform's organization API has one endpoint for each job. The collection path lists the RBAC Groups in the Claude Enterprise tenant, and the same path with a group's ID appended retrieves that single group:

```
GET /v1/organizations/rbac_groups
GET /v1/organizations/rbac_groups/{rbac_group_id}
```

In the second request, replace `{rbac_group_id}` with the ID of the RBAC Group you want to look up.